**Q: My coworker can open whole tools inside Claude through interactive connectors and I can't. Is that a higher-tier plan thing?**

Plan tier is not the reason. According to Anthropic's changelog, the update that lets interactive connectors open the whole tool in Claude was rolling out on all plans, on the web and in the Claude desktop app. It ships as part of the new Claude, the version that brings chat and Cowork together, so you see it only once your account has the new Claude. If your coworker's account received it before yours, that would explain the difference. The connector also has to support opening the whole tool.